Developers of streaming applications who work with Kafka client libraries, Flink client libraries or Schema Registry have a plugin aimed at them in the Claude plugin marketplace on claude.com. It bundles skills for that audience and those technologies, several of them concerned with Confluent Cloud. The marketplace lists it under the name Streaming Skills Plugin.